# Timeline: from launch to in-meeting with the Zoom Windows Meeting SDK

The "Authentication Flow Pattern" guide in the Zoom plugin for Claude (in Anthropic's knowledge-work-plugins repository) describes the Zoom Windows Meeting SDK as a state machine, meaning a set of named states with a specific call or callback that moves the app from one to the next. In order, an app passes through these stages.

**UNINITIALIZED.** The program has started. Calling `InitSDK()` ends this state.

**INITIALIZED.** An app that needs proxy detection may now register a Network Connection Handler and wait for `onProxyDetectComplete()`. This step is optional. Next come `CreateAuthService()`, then `SetEvent` to attach the event listener, then `SDKAuth()` with the JWT (JSON Web Token).

**AUTHENTICATING.** `CreateAuthService()` plus `SDKAuth()` bring the app here. It processes Windows messages and waits for the `onAuthenticationReturn` callback.

**MEETING READY.** The app reaches this state when `onAuthenticationReturn` delivers `AUTHRET_SUCCESS`. It calls `CreateMeetingService` and then uses `Join()` or `Start()`.

**JOINING.** The request to join or start has been made, and the app waits for a status change. Controllers are not yet safe to use.

**IN MEETING.** `onMeetingStatusChanged` reports `MEETING_STATUS_INMEETING`. From this point the app can safely use controllers, `GetMeetingAudioController` among them.

The app's own calls drive some of these transitions, while the arrivals at MEETING READY and IN MEETING each depend on a callback from the SDK.